**Does the Zoom plugin for Claude have a React example for live captions, and what do I pass into it?**

Yes. The partner-built Zoom plugin in the anthropics/knowledge-work-plugins repository has a live transcription example in its video-sdk skill, and that example includes a TypeScript React component called `LiveTranscription` for the Zoom Video SDK for Web. It imports `VideoClient` and `LiveTranscriptionLanguage` from `@zoom/videosdk` and accepts two props: the SDK client and a boolean host flag.

```typescript
import React, { useState, useEffect, useRef } from 'react';
import { VideoClient, LiveTranscriptionLanguage } from '@zoom/videosdk';

interface TranscriptionProps {
  client: typeof VideoClient;
  isHost: boolean;
}
```

The component is declared as `React.FC<TranscriptionProps>` and destructures both `client` and `isHost`.